**Which terms apply when a Rust app calls Claude**

Two separate sets of terms are in play when a Rust application reaches Claude through the `anthropic` crate. Calls to the Claude API fall under the agreement you have with Anthropic. The library code in the crate, which is the pre-release Anthropic SDK for Rust, comes under an open license instead, and that license is Apache 2.0 (the Apache License, Version 2.0).